**Q: We've got a pile of tables that could each plausibly be called "revenue". Which part of Anthropic's analytics approach deals with that, and does it do anything else?**

The data foundations layer does, as described in Anthropic's article "How Anthropic enables self-service data analytics with Claude" (June 3, 2026). Made up of a warehouse's models, transforms, tests, tables and metadata, this layer is aimed primarily at ambiguity. The authors use revenue as their own example: if it resolves to one governed dataset instead of forty plausible candidates, the problem largely disappears before the agent ever has to search. The layer also holds the first defense against staleness, since the repo that defines the canonical models is the natural place to enforce that they stay current.